**An old entry that becomes reachable after an update**

A university IT lead, Tomás, set `builtinBrowserDefaultDomainPolicy` to `block` in Claude Desktop on third-party (3P), so Claude opens only listed sites in the built-in browser. A retired forum still sits in `builtinBrowserAllowedDomains`. He never cleaned it up, because he left it out of `allowedEgressHosts` and Claude couldn't reach it.

That shortcut depends on the version. Before Claude Desktop 20.12914.0, a site under `block` must be on both lists. In 20.12914.0 or later, Claude can open every site in `builtinBrowserAllowedDomains`, even one that `allowedEgressHosts` leaves out, so the forum would open to Claude.

Tomás needs to act before his devices update. For each site that Claude must not open, he either removes it from `builtinBrowserAllowedDomains` or adds it to `builtinBrowserBlockedDomains`. In Claude Desktop 19.9903.0 and later, a site on the blocked list stays blocked under `block` even when an allowed entry covers it.